Disappointing output on a first run is normal when Claude follows newly written instructions for a job, since the first version seldom gets everything right. The remedy is to show Claude what better looks like. You assess the result with your own judgment, rewrite it into the version you prefer, hand that back, and ask which instructions Claude would change. This run-edit-ask cycle is how AI Fluency for Scientists (beta) on Claude Academy teaches people to improve a skill.